`doceditor-integration` is an agent skill included in ONLYOFFICE Developer Tools, a Claude marketplace plugin. It offers guidance for generating a whole sample or demo integration of the ONLYOFFICE Document Editor from scratch, for v8.2.0 and later. Among the things it covers are project scaffolding and the decision between a reusable backend and a sample UI.